A graduate student planning her month wants to see the shape of a course before committing to it. She'd like to know what comes first and where the more advanced material sits.

AI Fluency for Scientists (beta), on Claude Academy, is organized into six sections, in this order:

1. Lay the groundwork
2. Give AI the context and goals it needs
3. Build good habits for working with AI
4. Learn to work agentically
5. Find the edge of Claude's evolving capabilities
6. Set benchmarks for the progress that matters to you

The first section has her plan how she'll collaborate with AI and set rules for what data to share. The last leaves her with a personal benchmark for judging new models. All 40 lessons together take about 3 hours.